Priya maintains two nearly identical Claude Code skills for database migrations: a brief one for low-effort sessions and a thorough one for high-effort sessions. Every edit has to be made twice, and teammates keep picking the wrong copy.

A single skill can mention the session's effort level in its own text. Claude Code 2.1.120, from April 28, 2026, let skills reference the current effort level by writing `${CLAUDE_EFFORT}` in their content. Priya can merge the two copies and put the placeholder in the instructions:

```text
The current effort level is ${CLAUDE_EFFORT}.
Scale the depth of the migration checks to that level.
```

The placeholder is written with the dollar sign and braces exactly as shown. Her teammates can check with `claude --version` that they run 2.1.120 or a later release.